# Troubleshooting: credential problems between Claude Code and an LLM gateway

An LLM gateway is an organization's proxy in front of the model provider, and Claude Code authenticates to it with a gateway credential. Three messages point to a problem with that credential.

## A startup warning ends in `auth may not work as expected`

**Cause:** Two credential sources are set, and the warning names both. Older Claude Code versions word it as `Auth conflict: Both a token (SOURCE) and an API key (SOURCE) are set`.

**Fix:** Decide which credential you want, then carry out the step that the warning lists for it.

## Requests fail with `401` and mention an invalid or unrecognized token

A LiteLLM gateway, for example, answers `Invalid proxy server token passed`.

**Cause:** Either the gateway never issued this credential, or Claude Code is sending it in a header that the gateway doesn't read.

**Fix:** Check which environment variable your kind of credential belongs in. A key that has been revoked must be regenerated at the gateway.

## `Your apiKeyHelper script is failing`

Non-interactive mode prints `apiKeyHelper failed:` to stderr for the same condition.

**Cause:** The `apiKeyHelper` setting holds a command that fetches a key for Claude Code. That command didn't produce a usable key, so requests go out with a placeholder key.

**Fix:** Run the command yourself, outside Claude Code, and read why it fails. If it reports an expired session, re-authenticate with your credential provider.